**`external_keys.create` with `"type": "aws"`**

`client.organization.external_keys.create` is the Python SDK method that registers a customer-managed encryption key (CMEK) as an external key through the Claude Platform Admin API. For a key in AWS KMS, `provider_config` holds `"type": "aws"` and `kms_arn`, which is the key ARN. The call needs an access token with the `org:admin` scope. Claude Platform on AWS has separate CMEK setup steps.

```python
client = anthropic.Anthropic()

external_key = client.organization.external_keys.create(
    display_name="<friendly-name>",
    geo="us",
    provider_config={"type": "aws", "kms_arn": "<key-arn>"},
)
```